Members and workspaces are the two Trello objects that have a read tool for Claude (`trelloReadMember`, `trelloReadWorkspace`) and no listed write counterpart. Six other objects do have one: `trelloWriteBoard` for boards, `trelloWriteCard` for cards, `trelloWriteChecklist` for checklists, `trelloWriteInbox` for the Inbox, `trelloWriteList` for lists and `trelloWritePlanner` for the Planner. Those six are the write tools of the Trello connector for Claude, according to its Claude marketplace entry.